A biology lecturer wants Claude to build a learning app that follows his own course rather than general material. His instinct is to boil a long chapter down to a dozen bullet points first, thinking the full text would be too much to send.

The better move is to paste the whole thing. Claude's context window, the material it can work with in a conversation, handles substantial content, so a complete textbook chapter, a set of lecture notes or a syllabus can go in as is. Claude extracts structure and prioritizes content more effectively from a complete source than from someone's condensed version.

He skips the summarizing, pastes the chapter and syllabus into the conversation, and asks Claude to make the app cover that material.